Nadia, a contractor, pasted her client's repository URL into Claude and got "Claude cannot access that resource." The repository opened normally in her browser.

In Claude's GitHub integration, that message means Claude couldn't reach the repository that was picked or pasted. When the repository does exist, the most likely cause is that it's private and Claude hasn't been given access yet.

The **here** link in the message opens the Claude GitHub App installation page on GitHub, which offers two routes. Nadia can grant access herself, to all of her repositories or only specific ones. For a repository owned by a GitHub organization she doesn't administer, which is the case with her client's, she requests access, and GitHub emails the organization's administrators. After access is granted, she picks the repository again.